**Q: I inherited an old service on Ruby 3.0 and want to call Claude from it. Did the Anthropic Ruby SDK keep supporting 3.0 in its early releases?**

No. Version 0.1.0-alpha.1 of the Anthropic Ruby SDK (anthropic-sdk-ruby), released on 2025-04-08, raised the minimum supported Ruby version to 3.1. At the time, Ruby 3.1 was the oldest version that was not end-of-life (EOL). The bump was listed as a breaking change, and from that release Ruby 3.0 fell below the supported minimum. Your service's Ruby version would need an upgrade before it could run on a supported setup. The 3.1 figure describes the April 2025 alpha release specifically.